A logistics analyst has watched her team's new agent handle three shipment disputes in a demo, and everyone liked what they saw. Her manager asks how they will know it is actually getting the work right, and she has no number to give him.

Anthropic's forward deployed engineering (FDE) team addresses this in step 07, "Create the evals," of its agent-building playbook, which Abby Sticha published on December 7, 2026. The team measures an agent against a golden dataset. That is a set of real cases, each holding two things: the inputs the agent sees and the outputs the work should produce. For the analyst, each entry would be a real dispute as the agent receives it, paired with the resolution it should get. The agent's performance is then judged against those expected outputs instead of impressions from a demo.